**Quoted snippets make a diff private**

Pinpointing a history edit is easier when the changed words are shown, but those words come from recorded end-user conversations. This line quotes part of a block removed from a user message:

```text
messages[2] (user) content[1] (text) removed: {"text":"<reminder>Answer in one sentenc...
```

It is an attribution line, printed while comparing successive Claude API requests to diagnose lost reasoning on Claude Haiku 5.5 or another preserved-thinking model. The tool that prints such lines is `prefix_diff.py`, and for this reason its results are not safe to pass around.